The SDK Architecture Pattern guide, in the video-sdk skill of the Zoom plugin in Anthropic's knowledge-work-plugins repository, sums up the Windows Zoom Video SDK in three steps: "Get singleton → Implement delegate → Subscribe & use." An app navigates to the singleton object it needs, implements event callbacks in `IZoomVideoSDKDelegate`, then calls methods and receives events. The guide says this works for every feature and applies it to video, chat, screen share and the command channel, among others.